**Five names in the Claude Code Analytics API that invite a wrong guess**

The Claude Code Analytics API (`/v1/organizations/usage_report/claude_code`, called with Admin API credentials) has several identifiers whose meaning is narrower than a quick reading suggests.

**`starting_at`**
*Guess:* results run from this date forward.
*Meaning:* it selects exactly one UTC day, formatted YYYY-MM-DD. It is a required string. The endpoint's other two parameters, the integer `limit` and the string `page`, are optional, so covering more days means sending more requests.

**`customer_type: "subscription"`**
*Guess:* the report includes everyone using a Claude subscription plan.
*Meaning:* records with `subscription`, like records with `api`, describe only usage authenticated against your Claude Console organization.

**`subscription_type`**
*Guess:* it is always filled in with a plan name.
*Meaning:* its values are `enterprise` and `team`, reflecting the type reported with the usage. Where none exists the field is `null`, so a parser must allow for that.

**`estimated_cost.amount`**
*Guess:* dollars.
*Meaning:* cents, and an estimate, given separately for each model in `model_breakdown`. Divide by 100 before display: `{"currency": "USD", "amount": 113}` becomes $1.13. The currency code is `USD` in every entry.

**`tool_actions`**
*Guess:* it supplies acceptance percentages.
*Meaning:* it supplies counts of proposals that the user accepted or rejected, under `edit_tool`, `multi_edit_tool`, `write_tool` and `notebook_edit_tool`. A percentage is your own arithmetic. Take this fragment:

```json
"write_tool": {
  "accepted": 8,
  "rejected": 1
}
```

Eight of nine Write proposals were accepted, which is about 89 percent.